**Our Claude Desktop SSH sessions show "Couldn't start Claude Code on build01", and the details complain about the owner of `/etc/claude-desktop-ssh/settings.json`. Can I just `chown` it back to root?**

No. Don't run `chown` or `chmod` on the existing file, even where the details suggest it, because an account that has the file open can still write to it. When another account may have been able to change what `/etc/claude-desktop-ssh` holds, you replace the whole folder: build a new one at `/etc/claude-desktop-ssh.new` and swap it in for the old one. Run the commands as root in a terminal on the host. Anthropic's warning about lost turns applies to this repair, so read it first. If an account other than root owned `/` or `/etc`, or could write to either, treat the host as compromised and stop the repair.